Dozens of varied, high-quality example outputs in a prompt can yield better performance from Claude than the handful that developers commonly include, according to Anthropic. The same goes for sharing long lists of instructions and procedures, a use case Anthropic labels "Detailed instruction sets". The feature it points to for this is prompt caching, which keeps frequently used context cached from one API call to the next.